"Low latency voice assistant with ElevenLabs" is a Claude Cookbook recipe by Adriaan Engelbrecht, dated November 2025 and tagged Integrations. It builds a voice assistant designed for low latency. ElevenLabs supplies both audio conversions, speech-to-text and text-to-speech, and the recipe combines those two capabilities with Claude. It is listed at platform.claude.com/cookbook.